An event-ticketing company retired its Claude-based venue assistant, and the bucket that held the assistant's safety data is no longer in use. Everything inside is past the retention period, so a DevOps engineer is ready to remove Anthropic's permissions and close the ticket.

The bucket served as customer-owned storage for Enterprise Frontier Safeguards (EFS), the beta offering that writes safety data to the customer's cloud account. After a customer stops using such a bucket, the next step is to delete its storage destination, if that's possible.

If the storage destination can't be deleted, the engineer must talk to the company's Anthropic account team before removing Anthropic's access to the bucket. Expired contents are no exception: the rule holds even once everything in the bucket is past the retention period. Until that conversation happens, Anthropic's access stays in place.